**Why keep summarizing what is already on disk?**

A developer of a sheet-music editor built her own agent harness, and it condenses the conversation whenever the context window (the text Claude can work with at once) fills up. The project directory already holds progress notes, test results and a detailed commit history, so she wonders whether the condensing step is needed.

That condensing step is compaction, and it is one of two options when a context window is cleared. The other is a brand new context window. Claude's latest models are extremely effective at discovering state from the local filesystem, and they perform especially well at using git to track state across multiple sessions. In some cases, relying on filesystem discovery is the better choice over compaction. A fresh window needs prescriptive startup instructions, for example:

```text
Review progress.txt, tests.json, and the git logs.
```